A developer of a crossword-construction agent wants the live viewer in his second browser, but the CLI keeps launching the default one. Copying the address over afterward gets him nowhere.

`ant beta:sessions connect --web` (`ant` CLI 1.32.0 or later) prints a URL for the Claude Console's viewer of a Claude Managed Agents session and opens it in the browser. That URL can be opened once, within 2 minutes of being printed, so the default browser has already used it. Reloading that same tab works, but opening the viewer anywhere else means running the command again.

Adding `--no-browser` skips the automatic launch:

```bash
ant beta:sessions connect sesn_011CZkZAtmR3yMPDzynEDxu7 --web --no-browser
```

He pastes the freshly printed URL into the browser he prefers, on the same machine, before the 2 minutes run out.